**Context editing, compaction and client-side pruning**

Context editing and compaction are server-side Claude API levers for long agent loops in which bulky results accumulate. A third option is a client-side prune, where the application itself removes old content at natural boundaries in the work. That prune is gated on models that run the preserved-thinking check, where client-side edits of earlier turns invalidate later thinking. All three should be skipped when loops are short or the cleared content is still needed.